**`search_meetings` and `get_meeting_assets`: scopes named in errors**

`search_meetings` and `get_meeting_assets` are Zoom MCP tools whose missing-scope errors were recorded during testing in the partner-built Zoom plugin's MCP error reference. A scope is a permission carried by the access token. For `search_meetings`, the observed error named `meeting:read:search`. For `get_meeting_assets`, it named either `meeting:read:assets` or `meeting:read:assets:admin`.